Lena runs the default Haiku model as her main model in Claude Code for quick scripting, and she needs uncached turns on that model alone while debugging. The variable for this is `DISABLE_PROMPT_CACHING_HAIKU`:

```bash
export DISABLE_PROMPT_CACHING_HAIKU=1
```

It applies to the default Haiku model, which is whichever model the `haiku` alias resolves to. Prompt caching is switched off wherever that model runs, and this includes the main conversation when it is her main model.

Her version matters. Covering the main conversation requires Claude Code v2.1.283 or later, so if cache reads still appear on her own turns she should check which release she is running.